# Decision Guide: Choosing a Hook for a First Outreach Message

Anthropic's `outreach-composer` skill, part of the Small Business plugin, holds that a personalized email is one that could only have been sent to that person. A template with the company name merged in does not qualify. For each prospect, Claude looks for a hook, meaning the specific fact that grounds the message. The questions below follow the skill's ranking, strongest first.

**Is there a buying signal from `lead-finder`?** A permit filed, a location opened or a role posted is the strongest hook.

**Do the owner and the prospect share a connection or a customer?** This ranks second.

**Can the owner genuinely speak to something specific about the prospect's business?** This is third.

**Has the owner produced a relevant result for a similar customer?** This is the fourth and weakest of the ranked hooks.

**Is the hook thin?** When Apollo or Clay is connected, it can fill in contact and company detail such as role, tenure, company size and tech stack, which can make a thin hook usable. The skill classes this as enrichment data. It does not count as a hook by itself.

**Is category fit the only link?** Claude then writes a shorter, plainly cold message and says that it is cold. The skill's reasoning is that a fake-warm opener does more harm than an honest cold one: it reads as a mail merge and destroys credibility in the first line.

Whichever branch applies, the first message stays under 120 words, since owners in this segment sell to people who read on their phone between jobs.